**Pairing session: getting GitHub code in front of a Managed Agents agent (Go)**

*Priya:* My agent already exists in Claude Managed Agents and declares the GitHub MCP server. Where do I tell the Go SDK which repository to work on?

*Marc:* On the session. A repository is a session resource, so it goes in the `Resources` field of `anthropic.BetaSessionNewParams`. Each element is a union, and you pick `OfGitHubRepository`.

```go
session, err := client.Beta.Sessions.New(ctx, anthropic.BetaSessionNewParams{
    Agent:         anthropic.BetaSessionNewParamsAgentUnion{OfString: anthropic.String(agent.ID)},
    EnvironmentID: environment.ID,
    VaultIDs:      []string{vault.ID},
    AsyncTools: anthropic.BetaManagedAgentsSessionAsyncToolsParamsUnion{
        OfEnabled: &anthropic.BetaManagedAgentsSessionAsyncToolsEnabledParams{},
    },
    Resources: []anthropic.BetaSessionNewParamsResourceUnion{
        {
            OfGitHubRepository: &anthropic.BetaManagedAgentsGitHubRepositoryResourceParams{
                URL:                "https://github.com/org/repo",
                MountPath:          anthropic.String("/workspace/repo"),
                AuthorizationToken: "ghp_your_github_token",
            },
        },
    },
})
```

*Priya:* There's a vault in that call and also a token. Isn't one redundant?

*Marc:* They cover different things. A vault is a credential store, and this one holds the credential for the GitHub MCP server. The mount has its own `AuthorizationToken`.

*Priya:* Why is only `MountPath` wrapped?

*Marc:* That's how the struct is shaped. `URL` and `AuthorizationToken` are plain strings, and `MountPath` takes `anthropic.String`.

*Priya:* My change touches two codebases. Do I need two sessions?

*Marc:* One is enough. Append another `OfGitHubRepository` element, say `https://github.com/org/frontend` at `/workspace/frontend` and `https://github.com/org/backend` at `/workspace/backend`. Set the token on both elements.

*Priya:* And `agent.ID`?

*Marc:* Reuse the stored one. Agents are persistent, so `Beta.Agents.New` stays out of the request path.